**Q: We distributed the Claude Science desktop app to our Windows PCs ourselves. How did updating work, and could we stop it from checking on its own?**

By default, the Windows app checks for updates in the background. When one is ready it shows **Update available**, and the user chooses **Restart to update** to install it. Administrators who distribute the app themselves can turn off the background check by setting `auto_update = false` under `[update]` in `config.toml`:

```toml
[update]
auto_update = false
```

The setting belongs to the standalone Claude Science desktop app, which has closed. Access ended on December 16, 2026 (January 8, 2027 for Enterprise), the app is no longer offered for download, and Claude Science is now in Claude.